Per-app access tiers set how much control computer use gets over an app in the Claude Desktop Code tab. Browsers are capped at view-only, and terminals and IDEs are capped at click-only. The caps steer Claude toward the dedicated tool, such as Bash for shell commands or the Browser pane for browser work, even when computer use is active. Tiers are fixed by app category and can't be changed.